Five counts summarize a finished cite-check of a draft brief: how many citations were checked out of the total, how many could not be retrieved and need manual verification, how many were confirmed, how many were flagged as potential miscitations, and how many were flagged as misgrounded. The last category covers a cite that exists yet does not support the proposition. Reporting these figures at the end of the check is required by brief-section-drafter, a skill in Anthropic's claude-for-legal repository.